**Lowering the learning curve of an integration**

A builder may want an integration with Claude to be easier to learn, to use its tools consistently and reliably, and to carry best practices into every interaction. Ready-made workflows that switch on automatically when needed are a further goal. Anthropic's skills guide says users get all four outcomes when the builder pairs an MCP integration, which connects Claude to the service, with skills, folders of instructions that capture workflows.